Noor, a QA engineer, is testing a shared-screen support flow and wants console output at three moments: when things begin, when a support agent arrives and when everything is over.

The Zoom Cobrowse SDK exposes these moments as session events. In the features reference of the partner-built Zoom plugin for Claude (Anthropic's knowledge-work-plugins repository), a handler is registered on a `ZoomCobrowse` instance with `cobrowse.on(eventName, callback)`:

```javascript
cobrowse.on('sessionStarted', (session) => {
  console.log('Session started:', session.pin);
});

cobrowse.on('agentJoined', (agent) => {
  console.log('Agent joined:', agent.name);
});

cobrowse.on('sessionEnded', () => {
  console.log('Session ended');
});
```

Each callback receives something different. `sessionStarted` passes a session object from which Noor reads `session.pin`, and `agentJoined` passes an agent object exposing `agent.name`. The `sessionEnded` handler takes no argument, so her log line there is a fixed message.